A fleet-maintenance chatbot vendor has a working storage bucket of its own and is about to attach a second one that belongs to a trucking customer. The team treats the change as routine and assumes that its own bucket is unaffected.

During the beta of Enterprise Frontier Safeguards (EFS) on Claude Platform, that assumption can be wrong. Attaching a customer's bucket can affect whether Transcripts and Safety Cases arrive in the organization's buckets, and the vendor's own bucket is among them. For that reason, the vendor talks to its Anthropic account team before it attaches the trucking customer's bucket. The same conversation comes first if the vendor plans to register the customer's key.

One more step belongs before the connection: reading what the customer can see. Only after both does the vendor connect the bucket, setting the customer's user profile as it does so.